**Glossary for linked billing in Claude Platform OAuth**

**Beta Service.** The status of Claude Platform OAuth. It is prerelease software, provided under the Service Specific Terms and the developer's agreement with Anthropic, for example the Commercial Terms of Service. It might not be suitable for production use, and its endpoints, parameters and behavior can change while the beta lasts.

**`user-profiles-billing-2026-10-01`.** The beta header for linked billing, which is available in beta on the Claude API. A request needs it only when it sends `billing_policy`.

**Connection.** The record that ties a customer's Claude organization to one of the app's user profiles.

**Linking error.** An error that `auth.claude.com` returns while a customer is being linked. The app receives it on its redirect URI or from the code exchange. Whichever way it comes, no connection is made. `access_denied` and `user_profile_already_linked` are two examples.

**One-connection limit.** A rule that applies on both sides. At any time, a customer's organization can have a single connection to a given app, and each of the app's user profiles can have a single connection.

**`user_profile_already_linked`.** The error for a link attempt that would break that limit. The opening words of `error_description` show which side is already taken:

| `error_description` starts with | What is already connected |
| --- | --- |
| `This organization already has an active connection` | The organization, through another of the app's profiles |
| `This user profile already has an active connection` | The profile that the app sent, to another organization |

For example, a customer whose organization is linked through one profile and who then approves with a second profile gets the first description.